**First day with the Claude API in Python. I typed `claude-opus-4.8` and `claude-sonnet-5-0` as model names. What did I get wrong?**

Both strings break the alias format. In the alias of a current Claude model, the dot in the version number becomes a hyphen, which makes Claude Opus 4.8 `claude-opus-4-8`. A whole-number version carries no minor part at all, so Claude Sonnet 5 is `claude-sonnet-5`, with no `-0`. The other whole-number aliases are `claude-opus-5`, `claude-fable-5` and `claude-mythos-5` (verified organizations only).

Treat the pattern as a memory aid and copy exact IDs, since guessed IDs cause API errors. The Python SDK can list them:

```python
[m.id for m in client.models.list()]
```